**Three ways to shape a skills listing in the Claude API**

When listing skills through the Claude API, a caller can control how many results come back at once, which page of results is fetched, and whose skills are included. Each control maps to one query parameter of the beta List Skills endpoint, `GET /v1/skills`. The number of results per page comes from `limit`, the position in the list comes from the token in `page`, and the creator filter comes from `source`. None of the three is required, so a request with no query string is valid.